**Pointing at a tool by name in a system message**

When a Claude API application removes or adds a tool mid-conversation and wants to identify it by name alone, it fills the block's `tool` field with a type and a name. In Python:

```python
{"type": "tool_reference", "name": "get_weather"}
```

Two rules apply. An addition by name reaches only tools already declared in `tools[]`, and a removal message is valid only as the final message or directly ahead of an assistant message. Both `tool_addition` and `tool_removal` accept this object, the `tool_reference`, in the mid-conversation tool changes beta (`mid-conversation-tool-changes-2026-07-01` or `inline-tools-2026-09-15`), which does not support Claude Sonnet 5.